Hana has written the files for an expense-filing add-on and is about to push them untested, planning to fix whatever breaks after submission. She wants a way to try everything on her own laptop first.

Claude Code is the tool for this. A developer uses it to test and validate a Claude plugin before pushing it to GitHub and submitting it to Anthropic's directory. From the folder that contains `expense-reports`, Hana starts a session with the plugin loaded, and she validates the folder separately:

```bash
claude --plugin-dir ./expense-reports
claude plugin validate ./expense-reports
```

In the session, her `file-expense` skill appears as `/expense-reports:file-expense`. The validate command checks for syntax and schema errors and prints `✔ Validation passed` when the files parse. The directory's own README, license, and name checks run through **Validate** in the developer portal, not in the command.